**I've sat through plenty of AI trainings, and the tricks went stale fast. Won't Claude Academy's AI Fluency course have the same problem?**

It is designed to avoid that. "AI Fluency: Framework & Foundations" on Claude Academy sets out to build a lasting framework for working with AI systems, one that reaches past simple, temporary tips and tricks. Its stated goal is to develop skills that stay relevant as AI technology evolves. That framework rests on four competencies known as the 4Ds: Delegation, Description, Discernment, and Diligence. The principles and skills also apply across different AI systems, so what you learn is not tied to Claude or to any other single assistant.